A team making a mapping tool for hikers asks Claude to install a niche elevation package and pull trail data from a website, and neither step works. The cause is the design of the code execution tool, the Claude API feature that runs Bash commands and file operations for Claude.

Every operation happens in a secure, sandboxed container, and that container has no internet access. Claude therefore can't download packages while it runs. The libraries that come pre-installed are the only ones available.

The team should plan its prompts around those pre-installed libraries and drop the installation step. For the trail data, the developers can upload a file through the Files API and reference it in the message with a `container_upload` content block, so the code works on supplied data with no network call.